Whenever his translation service got turned away by the Claude API for going too fast, Dmitri's code paused for a fixed amount of time that he had guessed at, then tried again. He had no idea whether the pause was too short or wastefully long.

Guessing is unnecessary. When a request exceeds a Claude API rate limit, whether requests per minute, input tokens per minute or output tokens per minute, the response is a 429 error. That error comes with a `retry-after` header indicating how long to wait.

Dmitri can replace his hard-coded pause with logic that checks for status 429, reads the `retry-after` header, waits for the time it indicates, and then resends the request. The same error also describes which limit was exceeded, which is worth logging while the code waits.